**Q: I'm new to this plugin. When I choose a supplier in Claude for Manufacturing, what gets written down, and what if I go against its recommendation?**

The `supplier-quote-request` skill keeps a selection record of the buyer's decision. It carries five things: who decided, when, the bids that were on screen, the suppliers who had not responded, and whether the choice followed the skill's recommendation. If you choose a supplier other than the recommended one, the plugin's `approval-gates.md` file says that decision is recorded without argument. The shape of the record is defined in `contracts/supplier-bid.md`.